Draft decision logic, the AI steps inside it, schemas and test data are the things a Claude user can build and edit when working on automated decisions for a financial-services workspace. The word "draft" is part of how the capability is stated: "Build and edit draft decision logic, including AI steps, plus schemas and test data." This ability comes from the Taktile connector in the Claude marketplace, which links Claude to a user's Taktile workspace.